One ferry operator runs two projects on Claude. A passenger chat uses the Messages API, and a crew-planning helper uses Managed Agents. The developer wants a single module that hands timetable passages to both, in a form that Claude can attribute.

That form is the `search_result` content block, which wraps text with a `source` and a `title`. Where the block may go differs by product:

- **Messages API:** inside a tool result, or directly in a user message.
- **Managed Agents:** only in tool results.

A tool result is therefore the one placement that both products accept. Putting timetable blocks straight into the user message works for the passenger chat alone, and the crew-planning helper has to receive them from a tool. With Managed Agents, each block should set `citations.enabled` to `true`, and `agent.message` events don't include citations.